A city-tours startup shows its guides a transcript of each agent session, and the developer's first version turns every event into a chat bubble. Five event types beginning with `span.` look out of place there.

In Claude Managed Agents (beta), those span events are observability markers. They wrap activity so that timing and usage can be tracked, and the agent's reply content arrives separately in `agent.message`. The developer should route spans to a metrics log and keep them out of the transcript.

The five types fall into two groups. `span.model_request_start` and `span.model_request_end` wrap a model inference call. `span.outcome_evaluation_start`, `span.outcome_evaluation_ongoing` and `span.outcome_evaluation_end` track the evaluation of an outcome, which is the goal defined for the agent to work toward with `user.define_outcome`.